An inventory clerk who automates his stock reports tries to add up quantities from a query result, but every number arrives wrapped in quotation marks.

That is expected. The snowflake-api reference in Anthropic's claude-tag-plugins repository states that cells in the `data[]` array of a Snowflake SQL API v2 response are always JSON strings, regardless of the column's `type`:

```json
"data": [ ["1", "foo"], ["2", "bar"] ]
```

`fixed` and `real` columns give numeric strings such as `"42"` or `"3.14"`, `binary` gives a hex string, and `boolean` gives `"true"` or `"false"`. `variant`, `object` and `array` cells are JSON strings that need another parse, for example a second `jq` pass. NULL is the exception: it arrives as JSON `null`, or as the string `"null"` if the request set `nullable=false`. The clerk converts each cell according to its column type before summing.